**I'm new to the Compliance API. If an admin takes a custom role away from somebody, how does that appear?**

It appears as an `rbac_role_unassigned` activity when you query `GET /v1/compliance/activities` in the Claude Compliance API. That type means an admin unassigned an RBAC (role-based access control) custom role from a principal, the party that held the role. Three string fields identify what changed: `principal_id` says which principal lost the role, `principal_type` says what type of principal it is, and `role_id` says which role was unassigned. The `actor` field describes who performed the action, and `id`, `created_at`, `organization_id` and `organization_uuid` are optional.

```
GET /v1/compliance/activities?activity_types[]=rbac_role_unassigned
```